A reader of an equity research snapshot from the LSEG Financial Analytics Plugin is meant to meet the investment thesis first, summarized in 1-2 sentences. Supporting sections follow, giving the detail in tables, and the whole takes the form of a structured research note. Claude receives these instructions from the "Output Format" part of the plugin's `/research-equity` command, which is kept in Anthropic's `anthropics/financial-services` GitHub repository.